**Adoption brief: does a scheduled deployment fit this project?**

Recurring agent work, such as a daily digest or a weekly report, is what scheduled deployments in Claude Managed Agents are for. The agent starts its sessions autonomously on a cron schedule. Five facts decide whether the feature suits a project.

**Maturity.** It is a beta feature, and its beta header is `managed-agents-2026-04-01`. The Deployments API, a part of the Claude API, handles creation, management and run history. Python developers begin with `client.beta.deployments.create(...)`.

**Platform.** The beta is available on three platforms: the Claude API, Claude Platform on AWS, and Claude Models on Google Cloud (Anthropic managed).

**Model.** The supported models, grouped by family, are these:

- Fable: `claude-fable-5-2`, `claude-fable-5-1`, `claude-fable-5`
- Mythos: `claude-mythos-5-2`, `claude-mythos-5-1`, `claude-mythos-5`, `claude-mythos-preview`
- Opus: `claude-opus-5-6`, `claude-opus-5-5`, `claude-opus-5`, `claude-opus-4-8`, `claude-opus-4-7`, `claude-opus-4-6`, `claude-opus-4-5-20251101`
- Sonnet: `claude-sonnet-5-6`, `claude-sonnet-5-5`, `claude-sonnet-5`, `claude-sonnet-4-6`
- Haiku: `claude-haiku-5-5`, `claude-haiku-4-5-20251001`

**Retention.** Scheduled deployments do not qualify for zero data retention (ZDR). The single exception is self-hosted Managed Agents under Legacy ZDR. Sessions are stateful resources, which means a transcript stays until you delete it. A deployment that runs often therefore builds up transcripts over time unless someone removes them.

**Scale.** The ceiling is 1,000 scheduled deployments for each organization. A design that creates one deployment per customer or per project should be counted against that figure early, and teams that need a higher number should contact Anthropic support.